A sports-news startup sends its model traffic through a thin HTTP wrapper around the OpenAI Python SDK. The wrapper sets the credential header itself, then records a version header and a server processing time from each response. Pointed at Claude, the calls authenticate, but the latency chart is flat and the version column is blank.

Both observations match the Claude API's OpenAI SDK compatibility layer, the feature for testing Claude models with an official OpenAI SDK. The `authorization` header is fully supported, and the credential to use is a Developer API key from the Claude Console. Two OpenAI headers, `openai-version` and `openai-processing-ms`, are not returned.

The wrapper should treat those two headers as absent, drop the version column for Claude calls and, if the chart is still wanted, time each call in its own code.